**Must a token outlast the batch that uses it?**

It doesn't have to. When a paused Claude turn is resumed in a new Message Batch, validity matters only at the time of creating that batch. The risk comes earlier. If a response completed long before its batch ended, much of the 24 hours has already passed once the results arrive, and expiry may be close. That window, which opens when the response completes, is the lifetime of a Resumable Messages (beta) resumption token.